A doctoral student in cell biology is drafting a thesis chapter with Claude and needs a diagram of a signaling pathway. She also remembers making a similar figure last year and would like to find it without leaving the conversation.

The BioRender connector, listed in the Claude marketplace, covers both needs. Its listing describes it this way: "Search the BioRender library, find your files, and generate new scientific figures directly from Claude." The student can therefore look through BioRender's library, locate the figure she made earlier among her own files, or generate a new scientific figure, all from Claude.

To set it up, she opens the BioRender page in the Claude marketplace and selects "Add to Claude", which opens in a new tab.